**Q: Customer wants 50,000 pieces and our experience is at 500. How does quote-build in Claude for Manufacturing handle that?**

The quote-build skill tells Claude to flag the extrapolation explicitly whenever a customer asks for a quantity far outside anything the plant has run. Those very numbers are the example in the skill's cost-buildup reference: "A price at 50,000 derived from experience at 500 is an extrapolation, not a quote, and saying so protects everyone." The resulting figure should therefore be marked as stretched well beyond the quantities behind it, and it should not be presented as an ordinary quote.